# Code review: a retry loop around a Linked billing token refresh

The change under review renews a customer's OAuth access token for Linked billing (Claude Platform OAuth, beta) in Python. `refresh_connection()` and `RefreshOnHoldError` come from Anthropic's Python refresh sample.

```python
for attempt in range(5):
    try:
        return refresh_connection(connection_id)
    except RefreshOnHoldError:
        time.sleep(2**attempt)
```

**Blocking: remove the loop.** `RefreshOnHoldError` means that this customer's refresh token must not be sent again, and code must not catch it to try again. Resending the token can end the customer's link. The function also keeps failing for a held record, so the loop gains nothing.

**Automatic HTTP retries are out too.** The function calls `httpx2.post` with `httpx2.Timeout(10, connect=2)`, a 2-second connect limit and a 10-second read limit, and adds no retry layer. A replaced token that arrives after 30 seconds ends the connection.

**The one resend is already built in.** After a lost refresh, meaning one that might have taken effect without a usable answer, the function repeats the identical request once. It does so only if no more than `SECOND_REQUEST_DEADLINE_SECONDS = 4` seconds have passed since the first. Keep that constant under the 10-second read timeout, so that a request that timed out is never resent. A missed deadline, no answer or a non-`200` second status raises `RefreshOnHoldError` with the hold in place.

**Backoff belongs on the write.** Five attempts with `2**attempt`-second sleeps is the pattern that the function uses for saving new tokens after a successful refresh. It catches `OSError` there as a stand-in, so substitute your secret store's error type. If all five writes fail, the error's `new_tokens` holds the tokens still to be stored. Store them, and don't refresh again.